To pick a model for a subtitle translation service, a developer sends one bare Messages API request, with no `thinking` parameter, to three Claude models. He wonders whether each one is reasoning before it answers and whether the comparison is even.

It isn't, since each model falls into one of three groups for thinking, the reasoning Claude can do before its text:

- **Always on:** Claude Opus 5.6 (`claude-opus-5-6`) uses adaptive thinking, where Claude decides when and how much to think, and it can't be turned off.
- **On by default:** Claude Haiku 5.5 (`claude-haiku-5-5`) uses adaptive thinking when `thinking` is omitted.
- **Off by default:** Claude Opus 4.8 (`claude-opus-4-8`) thinks only when the request sets `thinking`.

He can bring Claude Opus 4.8 in line by adding `thinking: {"type": "adaptive"}`. Even then, adaptive thinking can skip a request that doesn't need it.